**Setting up an eval for a Claude-based checkout helper. How do I narrow the list of per-case extras down to the ones worth a column?**

Ask two things about the flow. The first is which of the side-channel metrics matter for your product. These are the measurements logged per case besides output quality: output length, tool-call count, refusals, hitting `max_tokens`, format adherence for structured output, cost and latency.

The second is whether anything has a hard product ceiling, a limit that the flow must stay within, such as "must answer in under 10 s." A ceiling like that points straight at a metric to track, in this example latency. `/claude-api build-eval` asks about ceilings in the same question where it offers the metric menu, so have yours ready when you choose.